**Which MCP questions reach the top levels**

A specification change, a Maintainer approval, a cross-cutting question or an escalated matter in the Model Context Protocol (MCP) project goes to the Core Maintainers. The first two reach them because a process requires their involvement. Only two kinds of matter go above that level: a governance decision that is contested, and a question on which the Core Maintainers are unable to decide. Those two are handled by the Lead Maintainers.